Service prices, shop hours and e-bike details for a bicycle repair shop are mixed in with instructions in its Python chatbot's prompt, and the developer wants reference material marked off clearly. Anthropic's customer support example for the Claude API wraps such material in `<static_context>` tags, one string constant per topic. This is an excerpt of its first block:

```python
STATIC_GREETINGS_AND_GENERAL = """
<static_context>
Acme Auto Insurance: Your Trusted Companion on the Road

Acme Insurance offers the following products:
- Car insurance
- Electric car insurance
- Two-wheeler insurance

Business hours: Monday-Friday, 9 AM - 5 PM EST
Customer service number: 1-800-123-4567
</static_context>
"""
```

The full block also carries the company description. Car insurance and electric car insurance each get a separate block in the same format, named `STATIC_CAR_INSURANCE` and `STATIC_ELECTRIC_CAR_INSURANCE`. The repair shop can mirror this with one general block, one for standard repairs and one for e-bikes.